**Finding sandbox deny paths that aren't enforced**

Listing a path as denied in Claude Code's sandbox does not block it when that path is on another computer. Change to the project folder and run `claude doctor`, which shows each such path along with how to block it. Claude Code signals the gap with `Sandbox deny paths on another computer are not enforced`, or with the singular form, `sandbox deny path on another computer is not enforced`.